Writing sight-reading exercises and planning a lesson around a piece are two separate piano-teaching tasks, and one Claude plugin handles each with its own skill. Lesson plans, which can be drawn up for any piece, come from piano-lesson-plan. Exercises for sight-reading come from piano-exercises. Both skills are included in the plugin named Sight Reading.